Four pieces of a Go request reflect the beta status of the Claude API's advisor tool. The parameters are an `anthropic.BetaMessageNewParams` value. The tool list has the type `[]anthropic.BetaToolUnionParam`. The beta itself is switched on with this field:

```go
Betas: []anthropic.AnthropicBeta{anthropic.AnthropicBetaAdvisorTool2026_03_01},
```

Last comes the method that sends the whole request, which sits under `client.Beta` in the Go SDK and is named `client.Beta.Messages.New`.